**Getting outside information to Claude in Claude Code**

Some of what Claude needs is not in the repository at all; it lives in your error dashboard or your issue tracker. Check first whether that system offers a command-line tool, because that tends to be the simplest connection for Claude Code. An unfamiliar tool needs no tutorial beyond telling Claude to look at `--help`. Pull requests and review comments take even less effort: Claude handles opening the former and reading the latter unprompted on how, as long as the `gh` CLI is installed and signed in.